Getting an answer from the Claude API is possible without ever creating an API key. For local development, the recommended route is to install the `ant` CLI and run `ant auth login`, after which the SDK and the CLI pick up the credentials on their own unless `ANTHROPIC_API_KEY` is set. Code that runs in CI, or on a server with an identity provider, has a different route, called Workload Identity Federation. App Attest is a further option. Together with CLI sign-in, these are Claude Platform's alternatives to API keys.